A platform engineer named Tobias has sketched a script that would clone a repository onto a company server, launch Claude Code against it, and delete the leftovers afterwards. Before he finishes it, he wonders whether something already does this for cloud sessions.

Claude Code self-hosted environments, in public beta on Team and Enterprise plans, do exactly that. Such an environment executes Claude Code cloud sessions on your own infrastructure through a runner, a process that you deploy. Left unconfigured, the runner clones the session's repository, spawns Claude Code, and cleans up, so Tobias's three steps are the defaults.

He only has to write code where those defaults don't fit. The extension points are wrapper scripts, which can supply per-session credentials, lifecycle hooks, and on-demand runner spawning. They range from provisioning a credential for each session to replacing checkout entirely.